The logic in an old hook script may need to be looked up after a Claude Code plugin has switched to prompt hooks, where an LLM applies written criteria, so archiving the script is recommended. The same switch is a chance to make validation stronger than it was, and the README should say why the prompt version is the better one. These three tips belong to "Migrating from Basic to Advanced Hooks", the migration guide of the hook-development skill in the plugin-dev toolkit (anthropics/claude-plugins-official).